**Q: If I pass my own string as `systemPrompt` in the Claude Agent SDK, Claude Code's safety rules and tool instructions still run underneath, right?**

They don't carry over from the preset. A custom string gives you complete control, and the SDK sends only the system prompt you provide. The tool guidance of the `claude_code` preset (the prompt the Claude Code CLI uses) is lost unless you include it, and you must add safety instructions yourself. Python's `system_prompt` works the same way.

That trade makes sense for an agent with a different surface, identity or permission model, or for a non-coding agent. If you only want extra rules, keep the preset and add to it:

```typescript
systemPrompt: { type: "preset", preset: "claude_code", append: "..." }
```